`allowNestedModelAccessUnderForceLogin` is a Boolean Claude Code setting, unset by default, that requires v2.1.327 or later. It lets `claude -p` commands in a self-hosted runner's sessions use the `--nested-model-access` flag on a host whose managed settings set `forceLoginOrgUUID`, or set `forceLoginMethod` to `"claudeai"`. Set it on runner hosts only. Any program on the machine can pose as the runner, so while the key is `true`, `forceLoginOrgUUID` and `forceLoginMethod` aren't a security boundary.